The review-contract skill, from the Legal Productivity Plugin in Anthropic's anthropics/knowledge-work-plugins repository, opens its workflow with four ordered steps. Step 1 is to accept the contract. Step 2 is to gather context from the user. Step 3 is to load the organization's playbook, which holds its contract review positions. Step 4 is a clause-by-clause analysis of the contract.